Every question asked in a board-certification study app is about the same 300-page exam guide, and the Python backend sends the whole PDF along with each one. The developer wants to send the guide a single time.

The Claude Files API does this. It stores an uploaded file and returns an ID, and Messages API requests then point to the stored file through a `file_id` in a content block. One upload serves many API calls.

```python
uploaded = client.files.upload(file=Path("exam_guide.pdf"))

guide_block = {
    "type": "document",
    "source": {"type": "file", "file_id": uploaded.id},
}
```

The app saves `uploaded.id` and places this block in the user message of each later request. The saving is in repeated uploads: the guide's content is still billed as input tokens whenever a message uses it. `client.files` requires Python SDK 0.124.0 or later.